**Token restrictions between MCP clients and servers**

The token handling rules of the Model Context Protocol (MCP) authorization specification, version 2026-07-28, limit which tokens may move over HTTP-based transports. On the client side, an MCP client MUST NOT send an MCP server any token except those issued by that server's authorization server, the entity that issues access tokens for use there. On the server side, an MCP server MUST only accept tokens valid for use with its own resources, and it MUST NOT accept or transit any others.